A director of a small food bank is wary of software designed by people who have never worked in a charity. She already uses Claude and wonders whether anything exists for it that was shaped by organizations like hers. The Claude for Nonprofits plugin fits that description: it was built with about 30 nonprofits. The plugin is a set of skills and connectors for Claude, and it was announced in a Claude changelog entry titled "Claude for Nonprofits adds a plugin for fundraising, marketing, and hiring." That title names three of the areas that the plugin covers. When her board asks what the tool is and who helped make it, she can say that it is a bundle of skills and connectors and that roughly 30 nonprofit organizations took part in building it.